**The one-way migration and what it costs to go back**

An upgrade of self-hosted Claude Managed Agents migrates the database, and that migration can't be reversed. Returning to the old release therefore turns on one question: can it run on the migrated database? When it can, the operator *redeploys* it and every record survives. When it refuses, the operator *restores* the database backup, and everything written since that backup started is lost.

The outcome need not be known in advance. An old release that refuses the database doesn't modify it, so an operator in doubt attempts the redeploy and falls back to the restore.

For releases 0.18.0 and earlier, two events settle the question. One is the start of a dynamic workflow run by any agent; a failed run counts. The other is a moment when all servers had the `skills.store` setting together, and removing the setting afterward doesn't undo it. After either event, those releases refuse the database. An operator who has seen no workflow run yet can prevent the first one by setting `workflows.enabled` to `false`.

Keeping every record doesn't mean that every session continues. With a redeploy of 0.16.x or earlier, sessions that the new release served can fail or end after the rollback and can lose their `/workspace` files. Those releases carry an infrastructure condition as well: where sandboxes run on Google Kubernetes Engine (GKE), a return to 0.16.x or earlier should happen only if the cluster is still on GKE 1.35, whichever method is used.